**Q: If scores are noisy, what can I believe from one eval run of a Claude model at a given effort level?**

Believe the telemetry. When you test a Claude model × effort combination during a cost-reduction search, three per-case measurements are honest signals even from a single run: realized thinking tokens, output tokens, and tool rounds. Small score differences are not, because sampling alone can move one eval pass by several points. So if your one run shows that a lower effort setting used fewer thinking tokens and fewer tool rounds per case, you can take that reading seriously. If the same run shows a score two points above or below another configuration, don't draw a ranking from it. The score from a single run serves as pass/fail evidence only.